To support the security of open-source software, Anthropic points to several concrete efforts on its cybersecurity solutions page. One is its work with the Linux Foundation. Another is its coordinated vulnerability disclosure (CVD) policy, listed alongside its pledge to disclose vulnerabilities responsibly when Claude finds them. The remaining effort is one that people apply through, and its name is Claude for Open Source.